# How to Report a Conduct Problem in anthropics/claude-for-legal

These steps follow the Code of Conduct (`CODE_OF_CONDUCT.md`) of Anthropic's GitHub repository `anthropics/claude-for-legal`, also called Claude for Legal. You may report behavior that you experienced yourself or behavior that you witnessed.

**Step 1: Check whether the behavior is unacceptable under the code.** The listed categories are:

1. Harassment, intimidation or discrimination in any form.
2. Trolling, insulting or derogatory comments, and personal or political attacks.
3. Harassment, whether public or private.
4. Publishing other people's private information without their explicit permission.
5. Other conduct that could reasonably be considered inappropriate in a professional setting.

The fifth category means that behavior can be unacceptable even when the first four do not name it.

**Step 2: Check where it happened.** Every project space is in scope, including issues, pull requests, discussions and any other communication channel associated with the project. Conduct in a public space also counts when the person was representing the project there.

**Step 3: Choose a channel.** Two routes are available. You can contact a project maintainer directly through GitHub. If the report does not need to be private, you can open an issue instead.

**Step 4: Know what is promised.** The code says that all reports will be reviewed promptly and "treated as confidentially as the reporting channel allows." Confidentiality therefore depends on the route chosen in Step 3, and the issue route is offered only for reports that do not need privacy.